**Can I see from my own side when Anthropic uses my key, or do I have to take it on trust?**

You can see it. Once a customer-managed encryption key (CMEK) attached to a Claude Platform workspace takes effect, Anthropic's calls to that key show up in your cloud provider's audit log. The condition is that the key has taken effect, while the **Workspace settings updated.** message in the Claude Console confirms that the workspace setting changed.

With Azure Key Vault there's a prerequisite: the vault needs a diagnostic setting for the `AuditEvent` log category. Without that setting, Anthropic's key operations leave no audit trail, so put it in place before you begin the setup.